In a home-lab troubleshooting app, Claude asks to fetch an article and run `uname -a` together. The app replies with the command output but trims its tool list to the shell tool, and receives a 400 ending ``but no `web_fetch` tool was provided``.

When a Claude API turn mixes a server tool (`web_fetch`, which the API runs) with client tools (which the app runs), the server tool waits. To continue, the app runs its client tools and sends a user message containing only `tool_result` blocks, one per `tool_use` block in that response:

```json
{
  "role": "user",
  "content": [
    {
      "type": "tool_result",
      "tool_use_id": "toolu_01PjgRJLbXrXEMZwDNYLnBqk",
      "content": "Linux demo-host 6.8.0-52-generic x86_64 GNU/Linux"
    }
  ]
}
```

The `tools` array must stay the same so the waiting server tool is still defined. Text added after the results also fails with a 400 when Claude called the server tool directly.